**The task needs one more site than the allow list has**

Midway through a research task, an agent limited to `example.com` might turn out to need `example.org` as well. Claude Managed Agents (beta) lets the developer handle this inside the existing session. While the session is idle, supply a revised `allowed_domains` list for `web_search`, `web_fetch` or both, and it governs the remainder of that session. A `blocked_domains` list can be revised in the same manner. The operation that carries the change is updating the session's tools.